**`accept` after the tool configuration has changed**

The `accept` type of `user.mcp_elicitation_response` normally makes Claude Managed Agents on Amazon Bedrock (beta) repeat the MCP tool call that was waiting for a person to act. There is an exception. If by that time the tool is removed or disabled, or the `mcp_servers` entry of that name (the agent's entry for the MCP server that asked) has changed, the service does not make the call. The tool call then ends with an error result.